**Someone told me the Epiq Discover tools for Claude have nothing for managing jobs, productions, saved searches or coding forms. Is that true?**

No. The Epiq Discover listing in the Claude marketplace includes tools for each of those areas of the eDiscovery platform:

- Jobs: `get_jobs`, `manage_job`, `list_job_templates`
- Productions: `create_production`, `list_productions`
- Saved searches: `manage_saved_searches`
- Tags and coding: `list_tags`, `manage_coding_forms`

`get_jobs` is the tool used to poll the job handle that a long-running operation returns. `create_production` is classed as destructive and requires human approval. Saved searches, tags, coding forms and production templates can be given by name, and an ambiguous name returns the candidate list.